Every quarter, a museum's visitor-guide agent gets a new server release, and the sole operator wonders whether the changes made at install time can be forgotten. In self-hosted Claude Managed Agents, five customizations each add a step to every upgrade:

- A separate database role for migrations, on Kubernetes or Docker Compose: name the role that the servers use, so they get privileges on new tables.
- The egress gateway on Kubernetes: build and push its image.
- A custom sandbox image on Kubernetes: compare the Dockerfile, then rebuild and push.
- The Files API on Kubernetes, when copying files in and out of sandboxes: build and push `cma-filesync`.
- Agent identity on Docker Compose: copy the `agent-identity` directory and repeat the `volumes:` edit.

The museum runs on Kubernetes with its own sandbox image and the gateway, so its upgrade checklist permanently carries those two steps.